**My read is that Anthropic's agent playbook doesn't stop at launch and has a whole phase for what comes after. Is that correct?**

Correct. The playbook from Anthropic's forward deployed engineering (FDE) team treats launch and what follows as two separate phases. In Phase 4, Go live, the team makes the go/no-go decision based on the evidence and finalizes go-live sign-off. Phase 5, Sustain, comes after that and has three parts: rolling the agent out, reducing human review as the agent earns trust, and naming an owner who keeps measuring it. Sustain is the last of the methodology's five phases.